Mei is the only technical person at a three-person design studio. She likes the idea of controlling where her agent's tools run, but the studio has no servers of its own, and she does not want to manage compute or keep workloads isolated herself.

Claude Managed Agents gives her two routes for a self-hosted sandbox, which is an environment the customer controls and in which the agent's tools run. One route is to run the sandbox on the customer's own infrastructure. The other is to let a managed provider handle compute and isolation. Anthropic names Cloudflare, Daytona, Modal and Vercel as examples of such providers.

Because the studio has no infrastructure, the second route fits Mei: a provider such as Modal or Vercel takes on compute and isolation. The feature was announced in public beta on May 19, 2026.